Stronger safeguards with no loss of the privacy and control that enterprises expect: that is the goal proposed for safety monitoring of frontier AI in a December 18, 2026 Anthropic interview. Five questions were offered for security leaders, covering the data analyzed, access to it, retention, the output of the review, and where the resulting signals ultimately live. The speaker, who held that the way monitoring is built counts as much as the monitoring itself, was Meir Amiel, Salesforce's President and Chief Trust and Infrastructure Officer.